**Q: Zoom Windows Meeting SDK: which callbacks report breakout start failures and time left on the clock?**

Both come through `IBOAdminEvent`, the listener for the breakout room Admin role, which also receives help requests. `onStartBOError(BOControllerError errCode)` reports an error when starting breakout rooms and passes the error code. `onBOEndTimerUpdated(int remaining, bool isTimesUpNotice)` reports the breakout room timer, with `remaining` giving the seconds left. The Zoom plugin's breakout rooms example, in Anthropic's knowledge-work-plugins repository, overrides both in a class named `BOAdminEventListener` and logs the error code and the seconds remaining.

```cpp
void onStartBOError(BOControllerError errCode) override {
    std::cerr << "[BO] Start error: " << errCode << std::endl;
}

void onBOEndTimerUpdated(int remaining, bool isTimesUpNotice) override {
    std::cout << "[BO] Timer: " << remaining << " seconds remaining" << std::endl;
}
```